Some Claude API code forces a call to a tool solely so that the tool's arguments come back as JSON. That pattern fails on models that reject forced tool use, such as Claude Opus 5.5, Claude Mythos 5.1, and Claude Fable 5.2, because `tool_choice` types `tool` and `any` produce a 400 there. When JSON extraction was the whole reason for the forced call, the feature to use is structured outputs, set through `output_config.format`.